Priya is an on-call engineer who compares her Claude Code sessions against server logs written in UTC. The times shown at the end of each turn use a different clock, and she keeps converting them in her head at three in the morning.

Claude Code 2.1.257 added two settings that address this: "Time format", whose key is `timeFormat`, and `timeZone`. They control the turn-end clock and the timestamps in the transcript view. Four kinds of format are available: 12-hour, 24-hour, 24-hour UTC, or a strftime pattern, which is a format string that spells out a custom date and time layout. Choosing 24-hour UTC makes both the turn-end clock and the transcript timestamps line up with her logs.